# Briefing: Access, Changes and Costs When Connecting Perspective AI to Claude

This briefing is for a team lead deciding whether to add the Perspective AI connector from the Claude marketplace. Perspective AI runs customer research through AI-moderated interviews, and the connector lets Claude act in that service as well as read from it.

**Access.** A Perspective AI account is required. The user signs in with OAuth, an authorization standard for connecting services, and Claude then works inside the workspaces that this user can already reach.

**What Claude can alter.** The listing discloses four kinds of change. Claude can create invite links for participants. It can send results to Slack, HubSpot, Gmail or a webhook, and it does so through automations that the user sets up. It can overwrite a study's settings. It can also delete automations, and that deletion is permanent.

**Tools involved.** Five listed tools carry the automation prefix: `automation_create`, `automation_list`, `automation_test`, `automation_update` and `automation_delete`. A separate group of three is named for conversations: `conversations_search`, `conversations_explorer` and `conversations_data_analysis`.

**Cost.** Tests that use AI participants draw on workspace credits.

**Points to raise with the team.** Overwritten study settings and permanently deleted automations are the two disclosed changes that replace or remove existing work. Results sent through automations go to destinations outside Perspective AI, namely Slack, HubSpot, Gmail or a webhook.